An individual who wants Claude to look up charities begins in Settings and opens Connectors there. The next choice is Browse connectors, where the person finds Benevity and selects it. Instructions then describe how to enable it, and following them completes the setup. These steps turn on the Benevity connector, which is available on Pro, Max, Ultra, Team, and Enterprise plans.